Server-to-Server (S2S) OAuth and the Authorization Code flow are the two Zoom authorization approaches addressed in the notes of the Zoom plugin's OAuth environment variables reference. The plugin is a partner-built Claude plugin in Anthropic's `knowledge-work-plugins` repository. Its reference advises: "Use S2S OAuth where user consent is not required." For the other approach it says: "Use Authorization Code flow when acting on behalf of a Zoom user."